Among its Important Notes, the deal-tracker skill in Anthropic's investment-banking plugin (anthropics/financial-services) sets three upkeep rules, each with a reason. The tracker should be updated weekly at minimum, since "stale trackers are worse than no tracker". Deals whose milestones are slipping should be flagged, because "early warning prevents surprises". Closed or dead deals should be archived separately so that the active view stays clean.